Specific, data-based recommendations are the last of five steps that Claude is instructed to take when producing an HR report with Anthropic's human-resources plugin. Before that come findings presented with context and caveats, analysis using appropriate statistical methods, and selection of the right data, whether uploaded, pasted or pulled from an HRIS (HR information system). The starting point is understanding the user's question. This sequence is the approach set out in the people-report skill of the knowledge-work-plugins repository.